Anthropic's Prompt Engineering Interactive Tutorial is a course on prompt engineering, the work of writing and troubleshooting prompts for a model. Its README states the intent as providing "a comprehensive step-by-step understanding of how to engineer optimal prompts within Claude." The course lives in the GitHub repository anthropics/prompt-eng-interactive-tutorial. It was written for models that have been retired and is no longer maintained.